`useSdkEventListener` is part of the Zoom Video SDK React Native wrapper, and together with `EventType` it powers event-driven state updates, meaning that an app's state changes in response to SDK events. The Zoom plugin, a partner-built Claude plugin in Anthropic's knowledge-work-plugins GitHub repository, names the two as a pair in its outline of the wrapper's structure. They appear there alongside `ZoomVideoSdkProvider`, which bootstraps the SDK lifecycle, and `useZoom()`, which exposes the helper modules.